Before a cloud architect at a publishing house can file her infrastructure request, she has to list every Google Cloud resource needed to put a sign-in layer between Claude Code and the models. The Google Cloud example deployment of Claude apps gateway, which is a working example to adapt and not a supported production deployment, gives her that inventory:

- A Cloud Run service or a GKE Deployment that runs the gateway container
- An Artifact Registry repository for the gateway image
- A Cloud SQL for PostgreSQL instance with a private IP only, which is the gateway's store for session state
- A service account with `roles/aiplatform.user`
- An HTTPS front end, which she provides
- Secret Manager, which holds four secrets: `gateway.yaml`, the JWT signing key, the OpenID Connect (OIDC) client secret, and the Postgres URL

The gateway runs inside a VPC alongside the database.